**Subscription currency on Claude Pro, Max, and Ultra plans**

Subscription currency is the currency in which a subscriber pays for a Claude Pro, Max, or Ultra plan bought on the web. It does not always match what Anthropic offers to people signing up in the same region: some subscribers are billed in a different currency than the one, or the several, that a new subscriber there would be offered. Plans bought through Claude for iOS or Claude for Android are billed by the Apple App Store or Google Play, and Anthropic does not issue their invoices.